# Timeline: from Claude Code 2.1.333 to 2.1.334

Anthropic's changelog for Claude Code, its agentic coding tool, is organized by version number. This timeline follows selected entries from two consecutive releases.

## 2.1.333

- **Code review.** The `/code-review` command gained REVIEW.md support. Local reviews follow the root REVIEW.md on the repository's default branch.
- **Workflows.** Claude became able to stop one running agent of a workflow while the others continue.
- **PowerShell.** A new environment variable, `CLAUDE_CODE_DISABLE_POWERSHELL_PARSER_OVERLAP=1`, stops a slow PowerShell parser before its retry starts, so that the two don't run together.
- **Plugin validation.** `claude plugin validate` added a `Runs` list, which shows the commands and servers named by a plugin's or marketplace's own files. With `--json`, the output added the names registered by a mod (extension code belonging to a plugin) and a mark on calls that may register other names.

## 2.1.334

- **Claude in Slack.** Under its Claude Tag entries, the changelog reports the removal of the earlier Claude in Slack app's remaining answers in workspaces not connected to Claude Tag. Pro and Max accounts were included, and most people now get a notice instead.
- **Claude Tag admin settings.** A Connected apps section was added at the top, showing the Slack connection with a button to manage it. Slack workspace and channel pages got the menu item "Copy settings to…" for sharing their attached access bundles with other workspaces and channels.